# Two requests or one: starting work in a Managed Agents session

Claude Managed Agents (beta) offers two routes from nothing to a working session. A session is an agent instance within an environment, and its basic lifecycle is to be created and then to receive a user event. The `initial_events` field folds both steps into the create call.

| | Create, then send | Create with `initial_events` |
| --- | --- | --- |
| What starts the agent loop | A user event sent after creation | A non-empty list in the create call |
| Further request needed to begin | Yes | No, the session is created as `running` |
| Content rules for each event | Those of the send events endpoint | The same rules |

The single-call route looks like this in Python (Amazon Bedrock needs changes to most such samples):

```python
seeded_session = client.beta.sessions.create(
    agent=agent.id,
    environment_id=environment.id,
    initial_events=[
        {
            "type": "user.message",
            "content": [
                {"type": "text", "text": "List the files in the working directory."}
            ],
        },
    ],
)

for event in client.beta.sessions.events.list(seeded_session.id):
    if event.type == "user.message":
        for block in event.content:
            if block.type == "text":
                print(f"Seeded event: {block.text}")
```

The loop is there because the create response does not repeat the seeded events. They are visible only by listing the session's events. They can be read back at once, since each one is validated, given an ID by the server and saved in list order before the response arrives.

Two edge cases matter for code that builds the list dynamically. If the list comes out empty, the call behaves as though the field were absent, so a user event still has to be sent. If a single event is invalid, the entire request is rejected and no session is created.